A student who wants outlines in IRAC, CREAC or case-briefing style, with a chosen level of rule detail, with or without policy discussion, or built from saved templates, is editing the outline preferences group in Anthropic's law-student plugin. Choices about the amount of pushback, Socratic versus summary teaching, and rewriting versus structural critique fall under the learning style group. The `/law-student:customize` skill in the claude-for-legal repository lists both groups for editing.